Being signed in under one email while following a link sent to another can interrupt activation of Claude Models on Google Cloud (Anthropic managed). The address to use is the contact email typed in at the start of the Anthropic organization setup, since that is where the setup link was delivered. The fix is to click **Log out and continue** and then use that contact address. The message that calls for this fix reads "Signed in as a different account."